**Two kinds of sorting in oncall-setup: capability slots and failure classes**

The `oncall-setup` skill belongs to `anthropics/oncall-kit`, an Anthropic reference implementation on GitHub that is unmaintained and closed to contributions. The skill bootstraps a Claude-assisted on-call for a channel or repo by discovering connectors, mining incident history into draft triage playbooks, interviewing a human for policy, validating against held-out incidents and installing scheduled routines. Its first two phases each sort things into categories, in different ways.

| | Phase 0 (Discover) | Phase 1 (Mine) |
|---|---|---|
| Items sorted | Connected tools | Resolved incidents from agreed sources |
| Categories | Seven fixed capability slots | 3–7 failure classes drawn from the data |
| Naming | Set by the kit | By symptom, not root cause |
| Leftovers | Missing tools recorded as gaps | An `uncategorized` list |

The fixed slots keep vendor names out of the rest of the kit. `metrics` covers dashboards and time-series, `logs` is the searchable log store, and `pager` handles paging and incident history. `code` covers PRs, diffs, CODEOWNERS and deploy history, while `deploys` is the deploy or release feed when that is separate from `code`. `alert-channels` names the Slack channels where alerts and incident chatter land, and `incidents` records where incident records live.

For `incidents`, threads in the on-call channel are the zero-infrastructure default, and per-incident channels, pager incident objects or tickets are also accepted. Claude is directed to follow the team's current way of declaring incidents and never to create a new process during setup.

Failure classes should together cover at least 80% of incidents, and an incident that fits none is not forced into one. The skill's naming example prefers "merge queue stalled" to "the Redis bug".